# Code review: an Admin API script that activates or discards an External Storage

The Python SDK script below targets customer-owned storage for Enterprise Frontier Safeguards (beta) on Google Cloud Storage. An External Storage is Anthropic's record of your bucket. The author wanted to verify the bucket after a Terraform apply and discard the record if verification failed.

```python
import anthropic

client = anthropic.Anthropic()
storage_id = "estrg_01SDCCSbTxrXDpWc1phhtcfK"

storage = client.beta.organization.external_storage.activate(storage_id)

if storage.status.type != "available":
    client.beta.organization.external_storage.delete(storage_id)
```

**The call shape is right.** Activation needs only the ID and sends no body, and `available` is the status after all of Anthropic's checks pass.

**The failure branch looks in the wrong place.** A failed check comes back as a 400 error whose `error.details.error_code` is `storage_verification_failed`. The script should show the operator every `message` in `error.details.failed_checks`.

**Deleting is the wrong default.** The remedy is to act on those messages and resend the request, pausing 10 minutes first if Terraform was applied again. If a `message` asks for new External Storage, the next activation must use the new record's ID.

**Handle 503 separately.** A 503 without `error.details.error_code` says that Anthropic was unable to run its check. Retry after a few minutes, and bring in your Anthropic account team if the error persists. The request that attaches the bucket to a workspace can return the same error and needs the same handling.

**The delete has its own errors.** `external_storage_in_workspace_policy` means your organization's policy lists the bucket, so someone must remove it from the policy in the Claude Console before the delete is resent. `external_storage_in_use` means a workspace has used the bucket. Detaching doesn't clear that state, because the status remains `active` or `draining` after the final detach. The script should tell the operator to contact the account team.